Halfway through long sessions, users of a screenplay-editing tool sometimes ask for a deep structural critique after dozens of light line edits. The developer wants Claude to work harder on that one turn without losing the prompt cache built up over the conversation.

Per-message effort handles this. Effort is the setting that controls how many tokens Claude spends, and a per-message `output_config` changes its level mid-conversation while preserving the prompt cache. The tool can raise the level for the critique and lower it again for later edits.

Two conditions need checking. The model must support the feature, as Claude Fable 5.2, Claude Mythos 5.2 and Claude Opus 5.6 do. The platform must also be a supported one, since per-message effort is available on supported platforms only.